After a product launch flooded the sales team's Slack channel with hundreds of messages, an account executive notices that Claude has stopped picking up questions there. She is thinking about removing and re-adding it.

A mention is enough. Under the default **Respond automatically** option, Claude Tag can stop reading a channel because of message volume or inactivity, and a person's `@Claude` mention reaches it in both situations. Once Claude posts its reply, it reads the channel's messages again.

A mention inside another app's or bot's message works the same way, except in the cases that block a bot's reply: the channel's **Respond automatically** setting is off, or the channel is a Slack Connect channel shared with another company. If the team's deal-alert bot includes `@Claude` in its message and neither case applies, that mention also brings Claude back.